If an approval rule such as `Bash(curl *)` fails to produce a prompt in Claude Desktop on a third-party (3P) deployment, there are two things to check. A device may run an older version, which discards such rules and lets the tool run unprompted, so every device should be updated first. Claude Code managed settings may also be taking precedence, as they usually do without `parentSettingsBehavior: merge`. Both cautions concern rule-style entries in `builtinToolPolicy`. An entry that is simply a tool name, for example `Bash`, continues to apply alongside those managed settings.